A contributor edited `pyproject.toml` in the claude-agent-sdk-python repository and worried that she might break packaging in a way nobody would notice until release day. The project has a check for this case that runs before merge.

Pull requests that touch the build scripts, `pyproject.toml`, or the publish workflow trigger `build-wheel-check.yml`. This workflow dry-runs the full build matrix, meaning the set of platform-specific wheels that a release of the Claude Agent SDK for Python builds. It also verifies that each wheel contains the bundled CLI, the copy of the Claude Code command-line tool that ships inside the package.

Because her change touched one of those files, the check ran on her pull request, and it would show a wheel missing its bundled CLI before the change was merged.